**Q: Parameter for quicker Opus 5.6 output on Google Cloud?**

Use fast mode, which gives faster output at premium pricing. The setting is:

```
speed: "fast"
```

Fast mode for Claude Opus 5.6 launched on December 21, 2026 on both Google Cloud offerings: Claude Models on Google Cloud (Anthropic managed) and Claude Models on Google Cloud (Google managed). The parameter and value are the same on each.

On the Google managed offering, you set `speed: "fast"` on a Messages API request, and Google Cloud sets the prices, so check Google Cloud's rates when you estimate the cost there.